Question 7 of the launch-your-agent founder interview, part of Anthropic's Claude Code skill for building Claude Managed Agents, asks "Should run #10 be smarter than run #1? What should it remember?" If the founder says each run is independent, the agent gets no memory store. If it should remember preferences, past decisions or what it already processed, it gets one `read_write` memory store attached to every session or deployment, seeded with 2–3 starter memories at launch.